**Briefing: the data behind the LSEG Financial Analytics Plugin**

*Subject.* The LSEG Financial Analytics Plugin, from Anthropic's anthropics/financial-services repository, integrates with the LFA MCP Server. MCP stands for Model Context Protocol, and this server gives the plugin access to LSEG financial data and analytics in nine domains.

*Coverage.*

| Domain | What the server provides |
|---|---|
| Bond Pricing | Bond and bond future valuation |
| FX Pricing | Spot and forward rates |
| Curves | Interest rate, credit, inflation and FX forward curves |
| Swaps | Interest rate swap pricing |
| Options | Option valuation with full Greeks |
| Volatility | FX and equity implied volatility surfaces |
| Quantitative Analytics | Analyst estimates, company fundamentals, equity prices, macro data |
| Time Series | Historical pricing summaries |
| YieldBook | Fixed income reference data, cashflows, scenarios, risk analytics |

Some domains sit close together and are easy to confuse. FX forward rates belong to FX Pricing, whereas FX forward curves belong to Curves. Option valuation falls under Options, while implied volatility surfaces form their own domain, Volatility.

*Reference.* The individual tools are documented in `CONNECTORS.md`, the plugin's complete tool reference.

*Access.* The plugin is installed with one command:

```
claude plugins add LSEG
```

Using it also depends on two requirements, namely access to the LSEG MCP Server with valid credentials and LSEG data entitlements for the relevant product offerings.